Records from one site must never end up in another site's dashboard, so Claude for Manufacturing builds the site name into each dashboard's title and each record key, for example `Fairview_2026-08-31` for a production day. A two-site plant consequently ends up with four dashboards: an Operations dashboard and a Quality Register for each location. A view combining several sites does not exist yet. The plugin states this arrangement as one dashboard per site.